**What is Unstructured Transform, and do I need to sign up for anything to use it with Claude?**

Unstructured Transform is a plugin listed in the Claude marketplace on claude.com. Its job is to turn real-world documents into clean, structured, AI-ready data, and its tagline is "Turn any document into AI-ready structured data." You do need to sign up for one thing: the plugin requires an Unstructured account, and that account is free. For more detail than the marketplace listing gives, the documentation is at docs.unstructured.io/transform.